Exploratory discussions are an example of where a mutual NDA fits, and one-way disclosures are an example of where a unilateral one does. To judge that fit, the agreement is first labeled as one of three types: mutual, unilateral from the disclosing side, or unilateral from the receiving side. The screen also verifies that the document stands alone instead of being a confidentiality section inside a larger commercial agreement. Together these make up the "Agreement Structure" check in triage-nda, a skill from the Legal plugin in Anthropic's knowledge-work-plugins GitHub repository.